**`resumption` is not present on every response (Python SDK)**

The `resumption` field inside `stop_details` carries the token that continues a paused turn in Resumable Messages, a Claude API beta (header `resumption-2026-10-08`). At stops such as `end_turn` or `tool_use`, the field is absent altogether. Client code therefore reads it only for the stop types that can pause, and checks that it exists before using it:

```python
def token_of(response):
    if details := response.stop_details:
        match details.type:
            case "max_tokens" | "server_timeout" | "pause_turn":
                resumption = details.resumption
                if resumption and resumption.type == "available":
                    return resumption.token
    return None
```